# Before and After: Four Wire-Level Changes on the Claude Platform, June 2026

An HTTP client sees the Claude Platform as paths, headers, request fields and response fields. The table lists four changes from June 2026 at that level.

| Date | Feature | What changed on the wire |
|---|---|---|
| June 18, 2026 | Code execution tool | SDKs added the tool `type` value `code_execution_20260120` |
| June 22, 2026 | MCP tunnels management API (research preview) | The path moved from `/v1/organizations/tunnels` to `/v1/tunnels` |
| June 29, 2026 | Fast mode on `claude-opus-4-6` | `speed: "fast"` stopped producing fast speed |
| June 30, 2026 | Session listing in Claude Managed Agents | `GET /v1/sessions` added `prev_page` to its response |

The first two rows differ in their need for a beta header. Version `code_execution_20260120`, which added REPL state persistence and was the minimum for programmatic tool calling, required none. The relocated tunnels API, now part of the Claude API instead of the Admin API, used `anthropic-beta: mcp-tunnels-2026-06-22` together with the `workspace:manage_tunnels` WIF scope. Its earlier surface stayed reachable during a migration window.

The last two rows concern response fields that a client has to read. After fast mode was removed for Claude Opus 4.6, a request with `speed: "fast"` returned no error and was charged standard rates instead of premium pricing. The `usage.speed` field told the caller which speed had been used. For session lists, `prev_page` appeared alongside the existing `next_page` cursor, and passing its value as the `page` parameter returned the previous page of sessions.